**Q: I pointed Claude Code at an enormous scanned image and it said the file is too large. Is there a size cap, and did Claude see any of it?**

The Read tool in Claude Code loads at most 128 MB from an image file. With a larger file nothing is read at all, and Claude gets this tool result:

```text
File is too large to read as an image (the limit is 128MB): <path>. If it is an image, resize it or export a smaller copy, then read that.
```

If Claude followed that advice and resized the image or read a smaller copy, you don't need to act. If Claude stopped at the error, export a copy under 128 MB yourself, for example at a lower resolution, and point Claude at the new file.